`stream=True`, `stream: true`, `runner.Streaming()`, `runner.streaming()`, `runner.each_streaming` and `NewToolRunnerStreaming` all serve one purpose: they make the Claude SDK tool runner (beta), the helper that automates the tool-use loop, deliver each turn as events. The first is a Python parameter and the second a TypeScript one. The next three are methods on the runner, in C#, Java and Ruby respectively. The last is a separate Go constructor, whose result you iterate with `runner.AllStreaming(ctx)`. PHP's runner cannot currently stream, and Rust has no runner.